To keep computer use working after migrating from Claude Fable 5.1 to Claude Fable 5.2, a developer on the Claude API has to change the tool declaration. The same holds on every other platform apart from Amazon Bedrock, because the older `computer_20251124` tool gets a 400 error there from Claude Fable 5.2. The fix is to remove that tool and declare the computer use toolset, whose identifier is `computer_toolset_20260801`.